**`output_config.task_budget` object**

`task_budget`, inside `output_config` in the beta Claude Messages API, configures token budget tracking across contexts. Its `type` is `"tokens"`, the only type currently supported. `total` is the token budget across all contexts in the session, with a minimum of 1024. The optional `remaining` has a minimum of 0, defaults to `total`, and serves to track usage across contexts when implementing compaction client-side.

```json
{
  "output_config": {
    "task_budget": {"type": "tokens", "total": 100000, "remaining": 60000}
  }
}
```